**Where is the `thinking-binding-controls-2026-08-01` beta available?**

*We call Claude Sonnet 5.6 through several clouds. Can one recovery path using `drop_block` cover all of them?*

It covers four platforms for certain. The beta `thinking-binding-controls-2026-08-01` enables `thinking.block_binding.prefix_mismatch_behavior`, whose `"drop_block"` value recovers a request that fails the history-editing check (the 400 raised when history changed after a thinking block was produced). It is available on the Claude API, Claude Platform on AWS, Bedrock and Vertex. Availability on Foundry is unconfirmed, so don't assume it there. For Foundry traffic, keep the manual route: strip the named thinking block and all later ones, or every thinking block if the history holds `role: "system"` messages or two same-role messages in a row, then retry once.